`kubectl wait --for=delete pod` sits in the middle of the Helm shutdown of a departing Claude Enterprise MCP tunnel install. It follows a scale to zero replicas, allows 330 seconds for the gateway pods to go, and gates the uninstall through `&&`.

```bash
kubectl -n mcp-tunnel scale deployment/mcp-tunnel --replicas=0
kubectl -n mcp-tunnel wait --for=delete pod --timeout=330s \
  -l app.kubernetes.io/instance=mcp-tunnel,app.kubernetes.io/component=gateway &&
  helm uninstall mcp-tunnel -n mcp-tunnel
```

On a timeout, check `kubectl -n mcp-tunnel get pods` for a stuck pod before running the commands again. Use the install's own cluster context and name. Argo CD and `kubectl apply` installs omit `&&` and `helm uninstall`.